Sam is finishing a Zoom app for a software training business and has reached the permissions screen. He has to decide what access to request so that the app can read live sound, picture, text and chat.

These permissions are called scopes. According to the Realtime Media Streams (RTMS) quickstart in the Zoom plugin for Claude, a General App for RTMS adds them through Scopes → Add Scopes, searching "rtms". Four cover meetings:

- `meeting:read:meeting_audio`
- `meeting:read:meeting_video`
- `meeting:read:meeting_transcript`
- `meeting:read:meeting_chat`

A matching four apply only if webinars are used:

- `webinar:read:webinar_audio`
- `webinar:read:webinar_video`
- `webinar:read:webinar_transcript`
- `webinar:read:webinar_chat`

Sam's business teaches in regular meetings, so he adds the first group alone. Should it begin running webinars, the app would need the second group as well, for eight scopes in total.